**`benchmark.json` in Agent Skill evals**

`benchmark.json` stores summary statistics per configuration for one Agent Skill eval iteration. Compute it once every run in the iteration is graded, and save it alongside the eval directories, for example at `csv-analyzer-workspace/iteration-1/benchmark.json`.

```json
{
  "run_summary": {
    "with_skill": {
      "pass_rate": { "mean": 0.83, "stddev": 0.06 },
      "time_seconds": { "mean": 45.0, "stddev": 12.0 },
      "tokens": { "mean": 3800, "stddev": 400 }
    },
    "without_skill": {
      "pass_rate": { "mean": 0.33, "stddev": 0.10 },
      "time_seconds": { "mean": 32.0, "stddev": 8.0 },
      "tokens": { "mean": 2100, "stddev": 300 }
    },
    "delta": {
      "pass_rate": 0.50,
      "time_seconds": 13.0,
      "tokens": 1700
    }
  }
}
```

The `with_skill` and `without_skill` objects give each metric as a `mean` and `stddev`, and `delta` gives the differences between the two configurations.